**Network-enforced egress as the layer behind URL checks**

Egress policy means rules on outbound connections, enforced by the network of the container that hosts the browser for Claude's browser toolset (beta, Python and TypeScript SDKs). It closes two gaps left by software checks. Request interception in the driver can't observe every request the browser makes, and the URL policy on `navigate` has no view of where a hostname resolves. One limit remains: when the rules are enforced outside the container, loopback traffic inside the container stays invisible to them.